"Tokens: why some inputs cost more than others" is an entry in the "Going deeper" part of Claude Academy's "How AI works" collection. A token is the unit in which Claude usage is measured. The entry teaches what a token is, how to predict the number of tokens a piece of text will use, and how tokens encode meaning.